**Full list of `kind` values for hillclimb attachments? Building an enum.**

There are nine in hillclimb state schema v2, where an `Attachment` describes an artifact shown in `report.html`:

```ts
kind?: "image" | "svg" | "html" | "pdf" | "json" | "text" | "code"
     | "file" | "url"
```

Make the field nullable or optional in your own types, because `kind` does not have to be set. When an adapter omits it from `state.json`, the kind is inferred from `ref`, the string that holds the attachment's path, `data:` URI or URL. An entry as short as `{ "ref": "inputs/diagram.svg" }` is therefore valid. Note that `svg` is separate from `image`, and `json`, `text` and `code` are three distinct values.